**`/install-github-app` in Claude Code**

`/install-github-app` installs the Claude GitHub App for a repository. Claude Code walks you through selecting a repo and configuring the integration, and an optional step sets up GitHub Actions workflows and secrets. The command works only with github.com repositories. If your repository's git remote is on gitlab.com or bitbucket.org, it prints a notice and exits without starting setup. To run Claude Code from GitLab pipelines, use GitLab CI/CD instead.